**Avoiding slowdowns as participants grow with legacy Zoom Video SDK rendering**

Performance drops significantly with more participants when each one has its own rendering control, says the partner-built Zoom plugin's Video SDK Web reference, because multiple controls use excessive resources. One control, by contrast, manages layout internally and efficiently. The pattern below is the one it marks as wrong. Its advice is one shared container for every stream, passed as `stream.renderVideo(videoContainer, userId, width, height, x, y, quality)`, for apps still using the deprecated `renderVideo()`.

```javascript
// WRONG: Creating separate controls per participant
participants.forEach(p => {
  const container = document.createElement('div');  // DON'T do this
  stream.renderVideo(container, p.id, ...);
});
```